**Q: Can I skip the approval prompt on Claude's saved logins? What's the catch?**

You can set a login to "Always allow", which lets Claude sign in without asking in most cases. The catch concerns the encryption key. For logins set to "Always allow", Anthropic holds the key and can open the password. Under the default, by comparison, a saved password is locked with your passkey and you approve every sign-in. The wording "in most cases" matters too, since the setting doesn't promise that Claude will never ask. Both options belong to saved logins for Claude's browser tasks, a beta feature announced on Dec 18, 2026, which lets Claude's cloud browser sign in to a site you saved earlier.